**When I write the lead's system prompt, do I paste in the worker's agent ID so it knows who to call?**

Use the worker's `name` in the prompt. The ID belongs in the roster, the `predefined_agents` list inside the lead's `multiagent` block. In Claude Managed Agents (beta), a research lead whose worker was created with `name="Web researcher"` can have a `system` prompt that opens like this:

```python
system="Plan the work. Delegate each independent, reading-heavy question to Web researcher, one self-contained task per spawn, several in parallel."
```

That Python argument to `client.beta.agents.create` tells the lead which work to delegate (independent, reading-heavy questions), how to package it (one self-contained task per spawn) and how to schedule it (several at once). Self-contained tasks matter because each spawned thread has its own fresh context window.